**Q: We have a working prototype on the Claude API and now need to ship it. I've been through plenty of sample code already. Does Anthropic publish anything deeper that is aimed at production?**

The Claude Platform use case guides are written for that stage. They are in-depth production guides for building common use cases with Claude, and the overview page is https://platform.claude.com/docs/en/about-claude/use-case-guides/overview.

Start at that overview and see whether your product matches one of the common use cases. The guides fill a different role from the Claude Cookbook (https://platform.claude.com/cookbook), which provides replicable code samples and implementations. For depth on building a common use case for production, read the use case guides.